**Troubleshooting guide: the `/diff` pane in Claude Code**

These cases concern the diff mod, the built-in plugin that draws the pane.

**A file shows `No diff content`.** It may be under a filter driver that the mod switched off; its hunks would otherwise set plain text against git's stored form. The bundled build disables drivers named in the repository's own config before any git command that may read the working tree, when the sandbox is on, asked for in any settings tier or ran this session, in scrub mode, when the cloud, Remote Control or a runner other than the self-hosted one started the session, when Desktop withholds the folder's settings, or when a settings file in any tier is unreadable. A kill switch turns this off, and git then runs those drivers.

**Working-tree reads don't run.** With that protection active, inspect the repository's config. Git is withheld if the config can't be fully read, has an `includeIf` other than `gitdir:` or `gitdir/i:`, names a git-lfs extension, or names a driver that can't be switched off.

**The pane lags.** It pauses after a slow fetch, then reads whatever changed meanwhile. Opening the pane, `/diff`, switching the base, `/clear` or `/resume` skips the pause, yet still queues behind a running fetch. An automatic open skips it only on its first ask.

**`/diff` did nothing.** A run that starts before the previous one finishes has no effect. Otherwise it opens or closes the pane, says which, remembers the choice, and pins the repository if none is pinned and the pane is closed.

**You want fresh state.** Either `/clear` or `/resume` forgets the session's state and pinned repository. Use `/clear` to keep an open pane, which is reread; `/resume` closes it.